**Why a subagent progress summary is late or missing**

A delay of up to 5 minutes in a subagent's progress summary can be expected behavior in the Claude Agent SDK for TypeScript from version 0.3.318. It happens during a wait for a response when the prompt cache is likely cold. A summary held this way is never delivered if the subagent finishes first. The option whose behavior changed is `agentProgressSummaries`.